The `thinking` parameter needs no value for Claude Opus 5 to think, since thinking is on by default for this model. Turning it off is written as follows:

```text
thinking: {"type": "disabled"}
```

Whether the Claude API accepts that value depends on effort, the parameter that controls how much the model thinks. At effort `high` or below, disabling is allowed. At `xhigh` or `max`, it is not, and a Claude Opus 5 request that carries both settings returns a 400 error.